**Q: I'd like my Claude API agent's conversation summarized early, around 30K tokens. Can I set that, and when does it happen if I set nothing?**

30K is too low. Server-side compaction (`compact_20260112`, beta header `compact-2026-01-12` as of March 2026) fires on a token threshold set by its `trigger` option, and the minimum is 50K tokens. Left alone, `trigger` defaults to 150K tokens. The server applies the threshold, so your code does not have to watch the token count and start the summary itself. Besides `trigger`, compaction has two other configurable options: `instructions` and `pause_after_compaction`. Since summarizing is lossy by design, remember that overly aggressive compaction can drop subtle context whose importance appears only later.